`sessions.create()` in Claude Managed Agents catches only some connectivity problems. It returns a 400 when `limited` networking blocks one of the agent's MCP server hosts. A wrong credential does not surface there, nor does a blocked host that the agent reaches only from the sandbox at run time; both appear on first use. For jobs relying on MCP servers, credentials or locked-down hosts, send one cheap probe turn, verify it, and then send the real kickoff:

```
Confirm you can reach <service> and list 1-2 items; don't start the task
```